An existing cURL command written for Anthropic's Messages API can be moved to Google's Agent Platform with little rewriting. Delete `model` from the request body, because the endpoint URL now says which Claude model to use. Then stop sending the version as a header and add it to the body under the name `anthropic_version`. Those are the two main edits that Claude Models on Google Cloud (Google managed) calls for, and the remainder of the request stays nearly the same.